The team behind an automated refactoring service hears one complaint from customers: jobs take too long. Their lead agent, Claude Fable 5.1, hands subtasks to helper agents (subagents) and pauses while each one runs. An engineer proposes removing the pause, and the product manager asks whether that will raise the bill or degrade the code.

On coding tasks, letting a Claude Fable 5.1 lead agent continue while its subagents run lowers the average time to completion. Quality, token usage, and cost stay similar, so the benefit is speed. The gain is an average across runs: Claude Fable 5.1 still often waits, and the savings come from the runs where it does other work. To make the change, the team has the subagent-starting tool return immediately, sends results back in later `user` messages, and adds a separate tool for waiting.